Zero data retention (ZDR) that an organization holds for eligible Claude API features does not follow its staff into every Claude product. Work done in the product interfaces of Claude Teams or Claude Enterprise is not ZDR-eligible, and for now neither is work done in Claude for Excel. Among these, only one combination has a ZDR option, a separately enabled offering for qualified accounts that is distinct from legacy zero data retention (Legacy ZDR): Claude Code on Claude Enterprise.